Outcomes plus Memory is the payoff of a Claude Managed Agent, according to the design notes in cma-primitives.md for the launch-your-agent skill. The notes describe Outcomes as a self-grading stop condition that acts as both safety rail and quality loop. They describe a memory store as "what makes run #10 smarter than run #1" and call it a strong candidate for the headline differentiator versus a chat.